**Q: So JAKALA only uses Claude inside the agents it builds for clients, correct?**

No, client-facing agents are one of two tracks. Anthropic's case study on JAKALA, a Milan-based data and AI company, describes a productivity layer and a production layer.

The productivity layer is Claude Enterprise, which JAKALA has deployed to more than 3,000 of its own employees. They include data scientists, AI consultants, planners, platform engineers, and corporate functions. The production layer is a network of agents built on the Claude Agent SDK, and these are the agents that JAKALA deploys in client environments.